Someone who wants to study body systems, molecular structures or a sequence of historical events by interacting with them can ask Claude to build the tool. One prompt can produce a working reference app, such as an anatomy explorer, a chemistry diagram or a timeline. The level of detail in that request matters, because the precision of what the person writes shapes how sophisticated Claude's interactive tool turns out.